An old spreadsheet saved as `.xls`, a PDF report, or a `.csv` export stored in OneDrive can all be read by Claude. The same goes for Word and PowerPoint files, including `.doc` and `.ppt`, current Excel workbooks, and other plain text such as `.txt` and `.json`. Files kept in SharePoint are reachable only with a work or school account, since a personal Microsoft account doesn't include SharePoint. The feature that provides this file access is Claude's Microsoft 365 connector.